**Reading execution transcripts to fix skill instructions**

Execution transcripts, the full logs of what the model did during Agent Skill eval runs, help diagnose the skill's instructions. Two patterns deserve attention. If the transcript shows the agent ignoring an instruction, that instruction may be ambiguous. If it shows the agent spending time on unproductive steps, the instructions behind those steps may need to be simplified or removed. In both cases the transcript explains why a run went wrong.